**Building a little dashboard of our Anthropic workspaces. Are tags a list of labels? And what formats do the color and dates use?**

Tags are not a list. In the example response for the Claude API's Get Workspace endpoint (`GET /v1/organizations/workspaces/{workspace_id}`, beta organization workspaces group), `tags` is an object that maps string keys to string values. The `display_color` field is a hex color code, and `created_at` and `archived_at` are timestamps with fractional seconds and a trailing `Z`:

```json
{
  "archived_at": "2024-11-01T23:59:27.427722Z",
  "created_at": "2024-10-30T23:58:27.427722Z",
  "display_color": "#6C5BB9",
  "tags": {
    "env": "prod",
    "team": "platform"
  }
}
```

For your dashboard, render each tag as a pair, such as `env` with `prod` and `team` with `platform`.